Lucia mentors a junior developer who wants to resolve his own review comments for practice, without automated commits landing on his branches.

PR Steward, which pushes commits to pull requests to address review feedback, can skip particular authors. Someone with an Owner role or the Claude Ship Admin permission opens **Organization settings > Claude Ship** and adds his GitHub username to **Excluded users**, under the **Steward** switch.

Months later he renames his GitHub account. The new username has to be added to **Excluded users**, because until then PR Steward can start on his pull requests. A rename has the opposite effect on **Runs for**, the setting that names whose pull requests PR Steward works on. If a person listed there changes their username, PR Steward doesn't start on their pull requests until the new name is added to that same list.